Bad input should be rejected before any background job exists. When Claude calls a slow tool such as `run_tests` without a usable `package`, an application using async tools on the Claude Messages API replies at once with a final result: content "Missing input: package" and `"status": "failed"`. At this same point, a risky tool compares its approval and values with your own records. Only a call that passes is submitted, and it gets this answer:

```python
{"type": "tool_result", "tool_use_id": tool_use_id, "content": "Started the tests of api. They are still running.", "status": "running"}
```

Anthropic's Python loop puts that sequence in a function named `first_result`.